**We're on the Team plan, not Enterprise. My understanding is that we can still get Claude's enterprise-managed authorization, but we have to request it. Correct?**

That's right. As of Anthropic's June 18, 2026 announcement, enterprise-managed authorization is in beta on both Team and Enterprise plans, and organizations need to apply for access. The feature is aimed at IT and admins. It lets an admin authorize an MCP connector once and provision it across the organization through an identity provider, starting with Okta, so that teams get access through their existing identity provider groups and roles.